An old design note for a wine pairing app says only "see Anthropic's 3.5 addendum", with no link. The engineer now responsible for the app scans the titles on the Claude Platform "Model cards" page, where Anthropic's detailed model documents are listed, and finds none containing the word "addendum".

The addendum has no entry of its own there. It is part of the Claude 3 Model Card, which provides detailed documentation of the Claude 3 models and includes the latest 3.5 addendum. The link to put in the design note is:

https://www.anthropic.com/claude-3-model-card

A separate entry, the Claude Haiku 3.5 and Sonnet 3.5 System Card, also has "3.5" in its title and is easy to grab by mistake. The entry described as including the latest 3.5 addendum is the Claude 3 Model Card.